**Q: After a few plain chat turns on a Claude message thread, I want a tool loop to take over. Must I copy the history into a fresh runner?**

There's no need to copy it. The SDK's beta tool runner can be created from the message thread helper you already have, and it then runs on that thread. Use `thread.tool_runner()` in Python, `thread.toolRunner()` in TypeScript and Java, `$thread->toolRunner()` in PHP, and `thread.tool_runner` in Ruby. Two SDKs take the tools as an argument: `thread.ToolRunner(tools)` in C# and `thread.NewToolRunner(tools)` in Go. Message threads are also in beta on the Claude API, and the helper refuses a turn that changes `tools` after the thread has a response.